`~/.aws/cli/cache` needs extra handling in Claude Code's Bash sandbox when an AWS profile assumes a role or uses SSO. On top of adding the `aws` tool's location to `filesystem.allowRead`, create this folder and add it to `filesystem.allowWrite`. For SSO, add `~/.aws/sso/cache` too, giving this value:

```json
["~/.aws/cli/cache", "~/.aws/sso/cache"]
```

Any sandboxed command can then replace the cached credentials, or leave a symlink there that later makes `aws` write a file outside the sandbox.